Three fast tests are used to probe a Zoom Meeting SDK Web integration. Does initialization and authentication succeed before the app tries to join or start? Does joining or starting complete once on the target platform, with no stale state? Do the audio, video and share controls respond to the events expected? The partner-built Zoom plugin for Claude calls these the "Quick Probes" in its Meeting SDK Web runbook, where they come just before the fast decision tree.